**Q: The self-hosted samples use `/workspace`, which our Linux hosts have. What should teammates on macOS use for local runs?**

A directory they can write to, such as `workspace` inside their home directory. The macOS root volume is read-only, so `mkdir` can't create `/workspace` there. A self-hosted Claude Managed Agents worker (beta) doesn't depend on that path. With the `ant` CLI worker, `--workdir` sets the working directory, which must exist before the worker starts:

```bash
mkdir -p "$HOME/workspace"
ant beta:worker poll --workdir "$HOME/workspace"
```

Since this path differs from `/workspace`, update the agent's system prompt so Claude can locate the skill files. Memory stores are a separate matter: using them on macOS requires preparing the macOS host first.